**A click with no position given is still valid**

No target point in a click request is not an error with the computer use tool in the Claude API (`computer_toolset_20260801`). It means "click here," at the cursor's present location. Your Python code therefore has to tolerate a missing `coordinate` key on `left_click`, which `.get` does by returning `None`. Typed text, by contrast, is indexed directly under `text` for the `type` member. Here `click` and `type_text` stand for your own functions, and `tool_input` is the call's `input`:

```python
match name:
    case "left_click":
        return click(tool_input.get("coordinate"))
    case "type":
        return type_text(tool_input["text"])
```